Two files sit on a research technician's drive. One came straight from the sequencing core's processing software, and the other came from a colleague who had already worked on the data in Python. He wonders whether both can go through the same quality check. With the single-cell-rna-qc skill in Anthropic's Bio-Research plugin, that depends on the format, and the skill supports two. The first is `.h5ad`, the AnnData format from scanpy/Python workflows. The second is `.h5`, the output of 10X Genomics Cell Ranger. If the colleague's file is an `.h5ad` file and the core's file is a Cell Ranger `.h5` file, both are supported inputs for the skill's quality control of single-cell RNA-seq data. The skill's pipeline script, `scripts/qc_analysis.py`, detects which of the two formats it was given and loads the file appropriately.